Before a release, a build engineer at a webinar-tools vendor wants a quick numerical check that the Zoom headers in the project require as many callbacks as the team expects.

The partner-built Zoom plugin's Virtual Method Implementation Guide (anthropics/knowledge-work-plugins) gives expected counts for Zoom Windows Meeting SDK v6.7.2.26830. Pure virtual methods, which a listener class must implement, are marked `= 0` in the headers, and `grep -c` counts the matching lines:

```bash
grep -c "= 0" SDK/x64/h/auth_service_interface.h      # Should be 6
grep -c "= 0" SDK/x64/h/meeting_service_interface.h   # Should be 9
```

By the guide's account, the authentication header should give 6 and the meeting header 9. Those figures belong to v6.7.2.26830. Other SDK versions may require different methods, so on another version the guide advises listing the methods with `grep "= 0"` and comparing them with its own lists.